Content generation effectiveness and response accuracy both carry a 100 percent target among the task metrics for a Claude support chatbot. The first checks whether Claude determines correctly when to generate informational content and how relevant that content is; in a car insurance chat, that means knowing when to produce a quote and how accurate the quote is. The second checks whether general company and product information given to the user is correct, judged against the information that Claude had in context.